**Admin Briefing: The Settings Behind Claude Plugin Sharing**

**Availability.** Plugin sharing, which lets a user share a plugin with others in the same organization, is generally available in Claude apps for Team and Enterprise plans, according to Anthropic's changelog entry "You can now share plugins".

**Sharing with people.** Plugin sharing with specific people follows the organization's skill sharing setting, the setting that controls whether skills can be shared. The two move together. An admin who turns skill sharing on should expect plugin sharing with people to turn on at the same moment, because enabling the first also enables the second.

**Default for regulated organizations.** Organizations with HIPAA readiness or other regulated configurations have skill sharing off by default. Since plugin sharing with people follows that setting, it starts off in those organizations as well.

**Sharing with groups.** Group sharing is an Enterprise capability, and it requires an admin to turn it on before users can share a plugin with a group. On Team plans, users share plugins with specific colleagues.

**Summary by plan**

| | Team | Enterprise |
|---|---|---|
| Plugin sharing in Claude apps | Generally available | Generally available |
| Sharing with specific people | Follows the skill sharing setting | Follows the skill sharing setting |
| Sharing with groups | Not listed for this plan | Available once an admin turns it on |